**We're porting a research assistant from direct Messages API calls to Managed Agents. Where does the `diagnostics` object go over there?**

It has no place there: cache diagnostics is not available in Managed Agents. The `diagnostics` object, which asks the API to compare a request with an earlier one and report where the prompt prefix diverged, works only with the Messages API (`/v1/messages`). There it is offered for all models on the Claude API and on Claude Models on Google Cloud (Anthropic managed). Any part of your assistant that still calls the Messages API directly can keep sending `diagnostics.previous_message_id` and reading `cache_miss_reason` to explain prompt cache misses. The parts that move to Managed Agents lose that option.